A bicycle manufacturer reaches Claude through Claude Platform on AWS. Its platform engineer is writing a script that pulls the organization's activity records into a weekly report, and she needs to know the path to call and the AWS permission to attach to the script's role.

The Activity Feed of the Compliance API is the match. It became available on Claude Platform on AWS on June 9, 2026, at this endpoint:

```
GET /v1/compliance/activities
```

IAM actions are the named permissions in AWS policies, and the one that authorized this endpoint was `ListComplianceActivities`. The engineer adds `ListComplianceActivities` to the policy for the script's role, then has the script request `/v1/compliance/activities` each week and build the report from what the feed returns.